**What goes into the number Polywhaler attaches to a trade?**

That number is the trade score. It runs from 0 to 100 and reads one Polymarket buy. Polywhaler lists five inputs:

1. How large a stake the buy puts on long odds.
2. The kind of market.
3. The buy's share of the market's volume.
4. The wallet's age.
5. The timing.

Claude can retrieve the score through the Polywhaler plugin when it looks up large prediction market trades. The score describes the buy, not the trader. Polywhaler calls it an algorithmic estimate from public trading activity, and says that a high score is not evidence of insider trading and that the score is not financial advice.